A vice president of engineering at a logistics company has finished a three-month trial of AI coding tools with two teams. She wants budget to extend the tools to the rest of the department, and the finance director keeps asking what the company gets back for the money.

Anthropic's guide "Scaling agentic coding across your organization" addresses her situation in its chapter on measuring return on investment (ROI). The guide states that pilots are only impactful if they drive value and highlight the art of the possible. It also says that for most engineering leaders, "how do we measure ROI?" remains the top question to answer when driving wider adoption of agentic coding. By that standard, she needs to show what value her trial delivered and what it revealed as possible.